A scoped key created in claude.ai is the credential a Claude Enterprise organization uses for the Claude Enterprise Analytics API, the RBAC (role-based access control) group and role endpoints, and the spend limits endpoints. The organization's primary owner creates it and gives it the scopes that match the endpoints it will call. Reading custom roles uses the `read:members` scope. These organizations do not use an `sk-ant-admin` Admin API key for those calls.